After an outage ended, Sam, a site reliability engineer, sent `@Claude !fast off` in the incident thread and expected it to go back to Sonnet, which it had used before. The next footer still named an Opus model.

In Claude Tag, turning fast mode off changes the speed and leaves the model alone. Fast mode runs on Opus, so Claude had moved Sam's Sonnet thread to Opus when he sent `!fast`, and the thread remains on Opus once fast mode ends. Getting the earlier model back takes a separate plain-language request, such as asking Claude to use Sonnet for the thread. The acknowledging reply still shows Opus in its footer; the following reply shows the model he asked for.